**The type is named `multiagent_20261001`, so I guessed there's a matching October beta header. If the API rejects the type, should I try swapping headers?**

Leave the headers as they are. Outside Amazon Bedrock, the `multiagent_20261001` type in Claude Managed Agents needs the `managed-agents-2026-04-01` beta header, and multiagent sessions require no additional one. The SDK sets that header automatically on every `client.beta.agents.*` and `client.beta.sessions.*` call.

Should the API reject the type, read and report the error it returns, and keep the beta headers your code sends unchanged. Check the platform too: on Amazon Bedrock the `multiagent` field takes only the older `coordinator` type, `{"type": "coordinator", "agents": [...]}`.